**Briefing: Japan in the Claude Partner Network Reseller Program**

*Who launched.* Five of the nine initial partners in Anthropic's reseller program for the Claude Partner Network were Japanese: Classmethod, KDDI iret, NEC Corporation, Nomura Research Institute (NRI) and Serverworks. The remaining four, Samsung SDS, LG CNS, Megazone Cloud and SK AX, launched in Korea. A reseller is a partner that sells Claude to its customers and holds the commercial relationship.

*Market context.* When it announced the program, Anthropic said the number of enterprises using Claude in Japan alone had increased tenfold since October 2025. It also said partners in Japan and Korea had delivered some of the most sophisticated Claude deployments.

*Anthropic's view.* Hidetoshi Tojo, Executive Officer and Head of Japan at Anthropic, said: "Companies in Japan have long grown alongside local partners they trust." He added that the program lets partners "bring Claude to customers in their own language and currency, through the contracts they already have."

*NEC's statement.* NEC said it is helping Japanese enterprises and public sector customers move AI into production with Claude. It combines systems integration and security expertise with lessons from using Claude company-wide as part of Client Zero, which NEC described as "our practice of being our own first customer."

*NRI's statement.* NRI said it has valued Claude's safety and performance since 2023. It reported that it has halved document review time and boosted development productivity through company-wide adoption of Claude Code.